**How much two prompt edits moved an eval score**

A rule for when to return null, plus a request to quote the supporting sentence before answering, took an overall eval score from 84% to 100% with no change of model. Reports lacking a risk section went from half correct to all correct. The eval had 50 project reports and a required minimum of 90%. The model was Claude Haiku 4.5, in a Claude Academy demo recorded in August 2026 for Meridian, a fictional engineering consultancy. Newer models will not reproduce these numbers.